**Q: We've shipped plenty of OAuth logins. Is Sign in with Claude stable enough to treat like any other provider?**

Not yet. Anthropic offers Sign in with Claude as a Beta Service, meaning prerelease software. Its endpoints, its parameters and its behavior can all change while the beta runs, and it might not be suitable for production use.

On the legal side, the feature is provided under your agreement with Anthropic, such as the Commercial Terms of Service (https://www.anthropic.com/legal/commercial-terms), and under the Service Specific Terms (https://www.anthropic.com/legal/service-specific-terms). Build with the expectation that the integration you write today may need changes before the beta ends.